A freelance web developer keeps one sandboxed agent running a long build on Windows, updates the tool, and opens a second session. The second session fails with `profile_grant_blocked_by_session`.

In Anthropic Sandbox Runtime (Windows alpha), `initialize()` sometimes re-runs the profile read grant before a session, for example after a release narrows what is readable. That refresh requires that no other sandbox session or command be running, and his build counts. Any refresh that does not finish, whether it fails, times out or is blocked, makes `initialize()` reject with a typed error. He waits for the build to end, closes that session and starts again.

He had also deleted one tool folder and moved another since the grant was made. Neither is a problem: a recorded object that no longer exists is dropped, and one that moved has its entry removed at its new location.